An operations engineer at an insurer wants to test an agent session from a terminal before any application code exists. She needs the address and headers.

Managed Agents sessions on Amazon Bedrock take input through the beta Send Events endpoint, reached on the regional Bedrock host with the session ID in the path:

```bash
curl https://bedrock.$AWS_REGION.amazonaws.com/anthropic/v1/sessions/$SESSION_ID/events \
    -H 'Content-Type: application/json' \
    -H 'anthropic-version: 2026-10-21' \
    -H 'anthropic-beta: managed-agents-2026-04-01' \
    --aws-sigv4 "aws:amz:$AWS_REGION:bedrock" \
    --user "$AWS_ACCESS_KEY_ID:$AWS_SECRET_ACCESS_KEY" \
    -H "x-amz-security-token: $AWS_SESSION_TOKEN" \
    -d '{"events": [{"type": "user.message", "content": [{"type": "text", "text": "Summarize claim 2291."}]}]}'
```

Three headers describe the request: `Content-Type: application/json` for the body, `anthropic-version: 2026-10-21` for the version, and `anthropic-beta: managed-agents-2026-04-01` for the beta. She sets `AWS_REGION` and `SESSION_ID` in her shell first, along with the three AWS credential variables used for signing. The path begins with `/anthropic/v1`, and the method is POST.